**Q: A teammate says prompt engineering is all it takes to get our Claude-powered recipe helper classed as non-promptable. Is he right?**

No. On Claude Platform, offerings are classified as promptable or non-promptable, and the non-promptable class depends on limits that your product enforces. A carefully written system prompt does help, but a prompt by itself isn't enough to qualify.

Your recipe helper also needs a restriction built into the product. That restriction can apply to what end customers are able to send, to what they are able to see, or to both. On the output side, for instance, Claude could return recipe IDs through structured outputs, and your code would look them up and display your own recipes. Keep the system prompt, and add enforcement around it.